A bash result from the Claude API's code execution tool holds either the run's output or an error, and Go code has to find out which before it touches stdout, the exit code or the file list. The Anthropic Go SDK marks the output case with the type string `"bash_code_execution_result"`; every other value sends the reader to `ErrorCode`. The block that carries this union is `anthropic.BashCodeExecutionToolResultBlock`.

```go
switch b := block.AsAny().(type) {
case anthropic.BashCodeExecutionToolResultBlock:
    if b.Content.Type != "bash_code_execution_result" {
        fmt.Println("error:", b.Content.ErrorCode)
    } else {
        fmt.Println(b.Content.Stdout, b.Content.ReturnCode)
    }
}
```